**Nothing has run yet. What do I base the cost of a Claude API latency benchmarking project on? I remember the prices roughly.**

Skip the remembered numbers and fetch the current Models Overview and Pricing documentation first. Those are the starting point for pricing a measured latency search, where many changes are weighed against each other on an eval.

With no runs behind you, the token counts come from what you already have: your logs, or your code. Price the plan from those counts, present it as a range, and state that the range is an estimate. It gets replaced by measured figures once the baseline run (your current setup alone on the eval's tasks) has finished.